In a group project for an architecture studio, Dele notices that his teammates paste the brief into an AI tool and then go with whichever design concept it returns. He wants a clear way to explain why that bothers him.

Claude Academy's AI Fluency for Students course offers a term for the role his team has given up: "the human in the loop." The course defines this as the decision-maker who steers AI interactions with judgment, creativity and ethics. One of its key takeaways is that being the human in the loop means maintaining decision-making control in all AI interactions.

Dele can put it to the team in those words. They may still consult the AI, but a person chooses the direction, applies design judgment and creativity, weighs the ethical side, and keeps the final call. Lesson 5 of the course covers the idea.